With AWS credentials, a platform approved by Anthropic lists eligibility list versions by signing its request with SigV4: `--aws-sigv4 "aws:amz:$AWS_REGION:aws-external-anthropic"` together with `--user "$AWS_ACCESS_KEY_ID:$AWS_SECRET_ACCESS_KEY"`. The session token travels in `x-amz-security-token` and the workspace in `anthropic-workspace-id`, alongside `anthropic-version: 2026-10-21` and `anthropic-beta: platform-efs-attestation-2026-11-05`. This is how the beta List Eligibility Lists method is called on Claude Platform on AWS, with a GET to the following URL and a `policy` query parameter.

```
https://aws-external-anthropic.$AWS_REGION.api.aws/v1/user_profiles/eligibility_lists
```